**SSH and WSL Code sessions with an mTLS gateway in Claude Desktop on 3P**

Code sessions over SSH or in Windows Subsystem for Linux (WSL) need extra preparation when the gateway for Claude Desktop on third-party (3P) requires mutual TLS (mTLS), meaning a TLS client certificate. Claude Code must also be given a certificate on the SSH host or in the WSL distribution. Take care if managed settings are used for this: new managed settings can replace Claude Desktop's policy, including the sandbox.